A merchandising director at a toy retailer would welcome an AI that keeps an eye on stock and pricing. What she won't accept is arriving one morning to find that software has marked down half the catalog on its own.

The merchant agent in Anthropic's commerce blueprint, which supports the people running a store, keeps that decision with her team. When the agent proactively suggests a change, a person approves it before anything goes live. Anthropic describes the arrangement this way: "users get the final say while their agent watches the store."

If the agent proposed a promotion on slow-selling puzzles based on the store's sales history, the proposal would wait for someone on her team. The promotion would reach customers only after that person approved it.